During lab meeting, a principal investigator points at a fold-change value on a slide and wants to know where it came from. The graduate student presenting got the value from an analysis he ran in a Claude chat with Claude Science, which adds scientific research tools to Claude. His first instinct is to rebuild the whole calculation in a spreadsheet that evening.

A faster first step is to ask Claude. When someone wants to see how a number or figure in a Claude Science analysis was made, they can put the question to Claude directly, for example: "How did you get the fold-change value for this gene?" The same approach works for a plot. Claude Science also lets him see the code that produced a result. Since Claude can make mistakes, he should check the result before relying on it in research or publication.